**Can I just talk to Claude on my phone?**

*Q: New here. My thumbs get tired writing long questions on my phone. Is there a way to say them out loud?*

A: Yes. The Claude mobile apps have a feature called dictation, which lets you speak your prompt to Claude so you don't have to type it. A prompt is simply the message or question you give Claude. You say it, the app converts your spoken words to text, and that text is what goes to Claude. If you have a long question that would be tedious to tap out on a phone keyboard, dictation is the feature to use.